**Q: I assumed connectors in Anthropic's directory get a different backend and their own auth flow. Would I need to rebuild my MCP server to switch from custom to directory?**

That assumption is wrong about the backend. In Claude, directory connectors (listed after Anthropic review) and custom connectors (added by URL) share the same MCP infrastructure, transport and authentication. The differences lie around the runtime: who reviews the server, how users discover it, how you distribute it, and certain features such as file transfers.

One runtime caveat applies if your server includes an MCP App. When the server is used as a custom connector, plan for the app's views to lose some device features.